Owen, a freelancer, once handed a client working code with no setup notes and no easy way to try it out. For his next contract he wants to say in advance everything that must be in the package when the work is finished.

A numbered list does this in the sample REST API prompt for Claude Code in Anthropic's guide "Scaling agentic coding across your organization". It expects eight deliverables:

1. a complete Express.js application with all endpoints implemented
2. a PostgreSQL database schema with setup scripts
3. a comprehensive test suite with high coverage
4. API documentation as a Swagger/OpenAPI spec
5. a README with setup instructions and API usage examples
6. Docker configuration for easy deployment
7. example environment configuration files
8. a Postman collection for API testing

The README and the Postman collection cover what Owen's client lacked, and he can tick off all eight before handover.